Yuki has a Python list called `chunks` holding the pieces of a very long engineering specification. She wants Claude to annotate each piece before indexing, but the specification won't fit in one prompt, so she needs a loop that picks background text for each piece.

Contextual retrieval with reduced context, from Claude Academy's "Claude with Amazon Bedrock" course, does it this way:

```python
for i, chunk in enumerate(chunks):
    context_parts = []
    context_parts.extend(chunks[:min(num_start_chunks, len(chunks))])
    
    start_idx = max(0, i - num_prev_chunks)
    context_parts.extend(chunks[start_idx:i])
    
    context = "\n".join(context_parts)
    
    contextualized_chunk = add_context(chunk, context)
    retriever.add_document({"content": contextualized_chunk})
```

`num_start_chunks` sets how many opening chunks to include, and `num_prev_chunks` how many come from just before the current one. `add_context` is the example's function that asks Claude to situate the chunk and returns the generated context, a newline and the chunk. `retriever` is the example's retriever object, which stores each result.